`tracerProvider` and `traces` are keys of the array given to the `openTelemetry` named argument of the Anthropic PHP SDK's `Client` constructor. The first key points the client at a specific OpenTelemetry tracer provider. The second holds a nested array in which `'contentMode' => 'content'` makes the client record content in its traces. Used together, they configure tracing for that Claude API client.

```php
use Anthropic\Client;

$client = new Client(
    openTelemetry: ['tracerProvider' => $tracerProvider, 'traces' => ['contentMode' => 'content']],
);
```